**How to Find and Book Care With Zocdoc Inside a Claude Chat**

The Zocdoc plugin for Claude lets a user go from a care request to a booked appointment in one conversation. Its page in the Claude marketplace has an "Add to Claude" link, and the process that it describes runs as follows.

1. **Say what you need.** Share with Claude the care that you are looking for.
2. **Explore the doctors.** Look through in-network doctors, those who participate in your insurance plan, who accept new patients.
3. **Compare ratings.** The ratings come from real patients.
4. **Check availability.** See the open appointments.
5. **Book.** Reserve the appointment instantly, without leaving the chat.

**The tools involved**

Zocdoc's plugin provides three tools, named `findCare`, `searchProviderByName` and `bookAppointment`. That is the full set listed for the plugin.

**How soon the visit may come**

An instant booking does not fix the date of the visit. Zocdoc's marketplace listing states that "One in three appointments take place within 48 hours of booking." Someone who books on a Monday at noon and is seen by Wednesday at noon would fall within that group. The figure is a proportion of appointments, so it does not promise that timing for any single booking.

**Who uses Zocdoc**

The same listing invites new users to join more than 20 million patients who, it says, trust Zocdoc to find and book care.